A developer is improving a quiz-generating app for history teachers, built on the Claude API, by running `/claude-api hillclimb`. That workflow runs a fixed eval (a scored test of the app), reads failures, changes the code and repeats. After the third round, the chat shows only a few lines: what was run, the score, what will be tried next and a path to open. She wants more depth and has started copying chat messages into her own notes.

The brevity is intended. The workflow gives one concise update per round and puts the detail in two files:

- `report.html`
- `narrative.md`

She can open those files for the fuller findings instead of piecing them together from the conversation. `report.html` is regenerated after each eval run finishes, and the round's update tells her the score along with the path.